**Federation rules for Okta: the recommended mapping**

Federation rules in Anthropic's Workload Identity Federation determine which external tokens can be exchanged for Claude API access tokens. With Okta, create a separate rule for each service app, the machine-to-machine application that requests tokens, rather than sharing one rule across apps. Within each rule, lock the `match` block to the narrowest scope that fits the use case, for example by setting `subject_prefix` to that app's full Client ID.